**Q: Got a C&D, triaged it with the ip-legal plugin, decided to negotiate. Next step?**

For a negotiate outcome, the `/ip-legal:cease-desist` skill in Anthropic's claude-for-legal repository tells Claude to start a holding letter or a negotiation track in the matter. This happens in Step 7 ("Hand off") of receive mode, the mode that triages a cease-and-desist letter someone sent you, and it depends on both the triage memo's recommendation and your confirmation. Negotiate is option B in the memo's list of six options. Its route differs from responding firmly, which is handed to `/ip-legal:cease-desist --send`, and from pre-empting or filing to cancel, which goes to outside counsel. The skill only drafts, so sending any letter remains your job after approval.